A new research associate in a protein chemistry group opens Claude for the first time with a folder full of notes, drafts and results. His instinct is to paste things in as they come to mind and decide about each one on the spot.

The Claude Academy course AI Fluency for Scientists (beta) advises a step before that. Its first section, "Lay the groundwork", says that before giving an AI your work, you should develop a plan for how you will collaborate with it and for what data you feel comfortable sharing with it. He would finish the section with an understanding of different approaches for collaborating with AI and with his own rules for what he wants to share. Those rules replace the case-by-case guessing, and they exist before any of his work is handed over.